Impatient with long test runs, an engineer on a survey-response tagger built on the Claude API raised the number of parallel requests midway through comparing speed-ups. Now the early and late timings were gathered under different loads.

A measured latency search, which weighs many changes on an eval, rules this out: total concurrency is settled alongside the decision rules and stays fixed for the whole search. He picks one figure before the first comparison and uses it for every pass.

There is one exception. Suppose the change under test is concurrency itself, or the number of items per request, such as several survey answers sent together. In that case he times the whole job instead, at production's concurrency, so the figure recorded is how long the full tagging job takes.